**Starting a follow-up task with one click from a Code cloud session**

A user working in a Code cloud session in Claude Desktop gained, on 2026-08-27, a one-click way to act on follow-up work proposed by Claude. The proposed task could run locally on the user's computer, run in the cloud, or continue inside the current session. Release v1.40609.0 introduced this capability under the name side-task suggestions.